The stronger system prompt for parallel tool use is the Claude API remedy for weak prompting. Claude 4 and later models make parallel calls by default when a request benefits from multiple tools, but default prompting might not be sufficient. This text tells Claude to prioritize parallel calls and to invoke all relevant tools simultaneously for independent operations:

```text
<use_parallel_tool_calls>
For maximum efficiency, whenever you perform multiple independent operations, invoke all relevant tools simultaneously rather than sequentially. Prioritize calling tools in parallel whenever possible. For example, when reading 3 files, run 3 tool calls in parallel to read all 3 files into context at the same time. When running multiple read-only commands like `ls` or `list_dir`, always run all of the commands in parallel. Err on the side of maximizing parallel tool calls rather than running too many tools sequentially.
</use_parallel_tool_calls>
```